`postMessage` in the Zoom Apps SDK depends on the app's instances being connected. The Zoom plugin's troubleshooting guide, part of Anthropic's `knowledge-work-plugins` repository, attributes a `postMessage` that is not received to instances that have no connection. Its fix is a matter of sequence: the app calls `connect()` first and then waits for `onConnect` before it sends.